**Which conversation changed, and in which project?**

Priya runs IT for an architecture firm and builds a weekly digest of how staff use Claude. She wants a line each time someone changes the settings of a conversation, grouped by project.

The activity feed of Anthropic's Compliance API records this as `claude_chat_settings_updated`, an activity logged when a user updates a conversation's settings. She filters the feed by type:

```
GET /v1/compliance/activities?activity_types[]=claude_chat_settings_updated
```

Each activity names the conversation in `claude_chat_id`, a tagged ID such as `claude_chat_01HX...`. For grouping, she reads `claude_project_id`, the ID of the project that the chat belongs to, if any. That field is optional and can be null, so her digest needs a bucket for entries without a project ID instead of assuming that every chat sits in a project.